**The Claude Console for Claude Platform on AWS**

The Claude Console at platform.claude.com is the web console that Claude Platform on AWS uses, and it is the standard one. After a user signs in from the AWS Console, it scopes itself to that user's Claude Platform on AWS organization. It also displays an **Account managed by AWS** indicator in the bottom-left of its sidebar.